A research plan can fix in advance when the team will judge whether to continue, change direction or quit. One month is assigned to one set of project assumptions and a later month to another set, and each review produces a Go, Pivot or Stop decision. In Anthropic's bio-research plugin, these scheduled reviews are called Decision Points. They close the Risk Mitigation Plan, which is page 2 of the Risk Assessment Document described in Skill 2 (Risk Assessment and Assumption Analysis) of the scientific-problem-selection skill.